**Could someone show the full Java wiring for a 300,000-token batch?** *My model supports `output-300k-2026-03-24`. I know the string, but not how the pieces fit together in the Claude Java SDK.*

Three things line up. The feature is a beta, so you submit the Message Batch through `client.beta().messages().batches()`. `BatchCreateParams` comes from the beta package. The beta name goes on the outer builder.

```java
import com.anthropic.models.beta.messages.batches.BatchCreateParams;

client.beta().messages().batches().create(BatchCreateParams.builder()
    .addBeta("output-300k-2026-03-24")
    .addRequest(BatchCreateParams.Request.builder()
        .customId("chapter-1")
        .params(BatchCreateParams.Request.Params.builder()
            .model(supportedModel)
            .maxTokens(300000L)
            .addUserMessage("Draft the full user manual")
            .build())
        .build())
    .build());
```

Here `supportedModel` is a string that holds your model ID. It can't be Claude Opus 5.6 or Claude Sonnet 5.6, because the beta doesn't raise the `max_tokens` cap on those two models.